After moving a car-parts lookup assistant to server-held conversations, its developer deleted every caching setting. The reasoning was that a server which already keeps the chat must also reuse the processed prompt.

That assumption is wrong for message threads, the beta Messages API feature enabled with the `message-threads-2026-08-12` header. A thread lets each later request carry only the new messages and the previous response `id`, which makes requests smaller and keeps time to first token lower. It does not cache the prompt. Prompt caching behaves the same with a thread as without one, so the developer still decides where the cache breakpoints go.

The fix is to put `cache_control` back, either as a top-level field on every request or as breakpoints on individual blocks. Nothing is cached until the full conversation, with `system` and `tools`, reaches the minimum cacheable length.